Tomás runs IT for a language school and has been asked to let Claude reach the teachers' meeting data, but he has never registered anything on the Zoom side. The OAuth setup guide in the partner-built Zoom plugin, from Anthropic's knowledge-work-plugins repository, lists five steps for creating the app that the Zoom MCP server needs.

1. Go to marketplace.zoom.us, choose Develop, then Build App.
2. Create a General app.
3. Configure it for user-level OAuth, which is the per-user MCP path where each person authorizes with their own Zoom account.
4. Set a redirect URL for the client or the local test environment.
5. Note the client ID and client secret.

Tomás needs these values later. The client ID and redirect URL go into the authorization URL, and the client ID and secret together authenticate the request that exchanges the authorization code for tokens.